At a logistics company, a platform engineer runs an agent that works for hours reconciling shipment records. As the job goes on, the material the agent holds keeps piling up, and she wants to know which techniques stop that buildup from getting out of hand.

The Code with Claude session "Getting more out of Claude Platform" names three capabilities for this problem: tool search, programmatic tool calling and compaction. Anthropic presents them together as ways to "keep context lean for long-running agents," where context means the material the model is working with during a task. They fall under managing context, one of the session's three goals alongside cutting cost and boosting intelligence. The session teaches them through live demos, so the engineer has three specific names to look for when she watches it.